Every task that Marcus gives Claude for his firmware repository stalls at the build step because a command-line tool is missing. His workaround is to open each request with a paragraph on how to install it.

Those tasks are cloud threads in a Claude project, meaning Claude Code cloud sessions that Claude starts from one coordinating conversation. Projects are in public beta on Pro, Max, Ultra, Team, and Enterprise plans. To install tools for cloud threads, Marcus adds a setup script to the cloud environment and puts the installation steps there.

If a thread reports "Setup script failed", he fixes the script in the environment. He then asks Claude in the project conversation to run the task in a new thread, so that the script runs again.